**What "can't tell" means for a Claude API latency test**

A changed setup finishes slightly faster than the current one on a Claude API workload, and the question is whether the difference is real. Answering it requires knowing how much identical runs differ, so the current setup goes through the project's eval two times. If the apparent gain is smaller than the spread between those two runs, it is inside the noise. Report "can't tell" and avoid claiming that the change had no effect.